A script like the one below ran against the 0.x surface of the `anthropic` Python SDK and breaks on 1.x, at the import and at the method call:

```python
from anthropic import AI_PROMPT, HUMAN_PROMPT

completion = client.completions.create(
    model="claude-2.1",
    max_tokens_to_sample=256,
    prompt=f"{HUMAN_PROMPT} Why is the sky blue?{AI_PROMPT}",
)
```

It relies on Text Completions (`/v1/complete`), which 1.x removes: both constants, the method and the `Completion` types are gone, and `AnthropicBedrock` loses them too. No mechanical edit fixes this part of the upgrade, which makes it unlike the rest. Each such call is rewritten for `client.messages.create()`.